# Decision guide: extended thinking on Microsoft Foundry

Extended thinking lets a Messages API request set a reasoning budget for Claude with `thinking.type: "enabled"` and `budget_tokens`. On Microsoft Foundry, the models that support it depend on who hosts them, so identify the hosting before choosing a model.

**Is your Foundry offering hosted on Azure?** Claude Haiku 4.5 is the one model with extended thinking there. Amazon Bedrock, meaning the offering that is distinct from bedrock-runtime, has the same single-model list.

**Is it hosted on Anthropic?** The choice is wider. Both Claude Opus 4.5 and Claude Haiku 4.5 are available. Claude Opus 4.6 and Claude Sonnet 4.6 are listed too, but as deprecated.

**Do you need a thinking budget on an Opus model?** That points to Foundry hosted on Anthropic, where Claude Opus 4.5 is the Opus version with available status.

**Must the same request design work under both hostings?** Pick Claude Haiku 4.5. It is available for extended thinking on both Foundry hostings, and no other model is available across every supporting platform. Its coverage also includes the Claude API, both Amazon Bedrock offerings, Claude Platform on AWS and both Google Cloud offerings.

**Were you planning on Claude Mythos Preview?** Neither Foundry hosting lists extended thinking for it. That combination appears only for the Messages API on the Claude API.

For new work, check first whether a fixed budget is needed at all. Extended thinking is a deprecated feature, and adaptive thinking is recommended for any model that accepts both modes.